**Were IG Group's non-technical staff able to pick up Claude easily?**

According to Olga Pirog, who leads IG Group's Data and AI transformation team, they were. In Anthropic's case study she said that Claude's natural conversation style made adoption seamless for non-technical stakeholders, the people who might struggle with typical AI interfaces. She added that no complex setup or extensive training was needed: once IG Group provided access, teams intuitively understood how to interact with Claude and began getting value immediately. The case study credits Claude's conversational design with significantly reducing the learning curve for these employees.